Consider a platform about to share a case with Customer A under Enterprise Frontier Safeguards (EFS). The Safety Case names A's user profile and lists five messages, two of which the platform sent for Customer B. Passing it along unchanged would expose B's messages to A. The platform removes those two and shows only the three sent with A's user profile. It sorts them by checking each message ID against its log of message IDs.